**What happens when a Claude turn can't be resumed**

A resume attempt that the API can't carry out never turns into a fresh start of the turn. You get an error back instead. For a 400 response of type `invalid_request_error`, a code with the `resumption_` prefix, such as `resumption_token_unusable`, tells you which fix to apply. With Resumable Messages, in beta on Claude Platform, read that code from `error.details.error_code`.